**The Claude Cookbook's FastAPI webhook handler for Managed Agents**

The reference FastAPI handler in the Claude Cookbook's production tutorial for Claude Managed Agents (April 8, 2026) verifies every request before acting. It computes an HMAC-SHA256 hex digest of the raw body keyed with the `whsec_...` signing secret, compares it to the `x-anthropic-signature` header using `hmac.compare_digest`, and returns 401 on a mismatch. It then reads the session id from `event["resource_id"]` and branches on `event["event_type"]`. This Python code is meant to be copied into your own server and depends on FastAPI.

```python
import hmac
import hashlib
import json
from fastapi import FastAPI, Header, HTTPException, Request

app = FastAPI()
WEBHOOK_SECRET = "whsec_..."  # from Console, load from your secrets manager

def verify(body: bytes, sig: str) -> bool:
    expected = hmac.new(WEBHOOK_SECRET.encode(), body, hashlib.sha256).hexdigest()
    return hmac.compare_digest(expected, sig)

@app.post("/webhooks/anthropic")
async def receive(req: Request, x_anthropic_signature: str = Header()):
    body = await req.body()
    if not verify(body, x_anthropic_signature):
        raise HTTPException(401)
    event = json.loads(body)
    session_id = event["resource_id"]
    if event["event_type"] == "session.status_idled":
        ...
    elif event["event_type"] == "session.budget_reached":
        ...
    return {"ok": True}
```